The SDK and the `ant` CLI offer no method that pauses an agent on a self-hosted Claude Managed Agents server. Pausing, which interrupts the agent's running sessions and refuses new work, is therefore sent as an HTTP request, for example with `curl` to `/v1/agents/{agent_id}/pause`. Unpausing is likewise done through an HTTP request.